A developer adds a new review rule and a code change in the same pull request, and the review ignores the rule. That outcome is expected in Claude Code's Code Review. The service looks for its instructions on the default branch or on the branch that the pull request targets, and the unmerged copy is not one it consults. Merging the `REVIEW.md` change first puts the rule where later reviews can pick it up.